To compare costs, a greeting-card shop generates verses with `claude-haiku-4-5-20251001` on weekdays and `claude-sonnet-5` on weekends. The developer is drafting a compatibility table of which model can report timing and token counts to the shop's monitoring tool.

That table has the wrong axis. OpenTelemetry tracing, which records each Claude request as a trace of steps called spans, is available on every model, so both of his choices qualify and swapping models changes nothing about eligibility.

The thing to check is the pairing of platform and API. Messages API tracing is listed on all seven platforms. Managed Agents tracing is listed on the Claude API, Claude Platform on AWS, and Claude Models on Google Cloud (Anthropic managed), and not on Amazon Bedrock, Amazon Bedrock (bedrock-runtime), Claude Models on Google Cloud (Google managed), or Microsoft Foundry.